Leaving `system` and `tools` off a continue request is correct on a Claude API message thread (beta), and that can suggest that connection settings are droppable as well. They are not. The API keeps no MCP server URL, no MCP authorization token and no container `id` for a thread. A changed token is accepted between requests without recreating the thread. Every request that relies on an MCP server or a container therefore carries the `mcp_servers` or `container` field again.